Flipping a feature flag should switch off a cinema chain's showtime assistant during an incident, and flipping it back should switch it on again. The developer's draft implements "off" by calling `client.beta.agents.archive` in Python and leaves a TODO for the reverse call.

That TODO cannot be completed. In Claude Managed Agents (beta), archiving an agent is permanent, and no unarchive operation exists. The archived agent becomes read-only and new sessions cannot reference it, although existing sessions continue. Agents have no `delete` method either, so `archive` is the only removal action available for them.

A reversible switch belongs in the application: when the flag is off, the backend skips `client.beta.sessions.create` and shows a holding message. Archiving is for an agent that the cinema chain will never start sessions with again. Had the draft already run, recovery would mean making a new agent with `client.beta.agents.create`.